**Q: Our Claude Code plugin marketplace lives in a Git repository that also tracks big files with Git LFS. Fetching it pulls all of them down. Is there a way to avoid that?**

Yes. Claude Code 2.1.153, released May 28, 2026, added a `skipLfs` option for plugin marketplace sources. It skips Git LFS (Large File Storage) downloads at two points: when the marketplace repository is cloned and when it is updated.

The option was added to two source types, `github` and `git`, so set it on a marketplace source of one of those kinds. Run `claude --version` to confirm that your installation is at least 2.1.153.